**Claude Approvals: "A classifier's definition cannot be used"**

*My pull request never touched a classifier, but the Claude Approvals check is titled "A classifier's definition cannot be used". Did I break something in my branch?*

That title points at the classifier definition on the default branch, so that is the copy to fix. To learn what's wrong with it, open a pull request that changes the definition, and it will show why the definition is refused. Don't confuse this with the similar title **A classifier definition is not valid**, which is fixed in the pull request where it appears. Both titles come from Claude Approvals, the check on GitHub pull requests that reports who still has to approve.